Computer use (beta), the Claude desktop app feature in which Claude operates the screen, mouse, and keyboard, is usually the third method Claude turns to. Claude normally tries a connector (a link to a tool such as email or a CRM) first, then the app's built-in browser, and uses computer use when neither fits, because clicking through one step at a time is the slowest of the three. It suits installed software with no connector, such as an accounting program, a design tool, or an internal company app, as well as work that moves between apps.